Forty developers at an ed-tech company use Claude Code daily, yet the adoption report built by the tooling team lists only twelve. The missing people all log in with their Claude Max or Team accounts.

The report draws on the Claude Code Analytics API, and the gap is expected. When someone signs in to Claude Code with a Claude subscription plan, such as Pro, Max, Team or Enterprise, the usage is attributed to their claude.ai organization. The API does not return it. Its records cover only usage authenticated against the Claude Console organization, so changing `limit` or fetching more pages will not bring those developers back.

The team can label the existing report as Console usage and track the rest elsewhere: OpenTelemetry export on any plan, the Analytics dashboard in claude.ai on Team and Enterprise plans, or the Claude Enterprise Analytics API for Claude Enterprise organizations.